**How do I return a picture along with some text from my tool?**

*My custom tool produces a short reading plus a JPEG. Can both go back to Claude in one result? What about a document?*

Yes to both. With the Claude API, make the `content` of your `tool_result` block a list and put a `text` block next to an `image` block:

```json
{
  "type": "tool_result",
  "tool_use_id": "toolu_01A09q90qw90lq917835lq9",
  "content": [
    { "type": "text", "text": "15 degrees" },
    {
      "type": "image",
      "source": {
        "type": "base64",
        "media_type": "image/jpeg",
        "data": "/9j/4AAQSkZJRg..."
      }
    }
  ]
}
```

Documents mix with text in the same way. Here is a plain-text `document` block that you could place in that list:

```json
{
  "type": "document",
  "source": { "type": "text", "media_type": "text/plain", "data": "15 degrees" }
}
```

Send the `tool_result` block inside a `user` message.